**Q: I assume the calendar skill in the Content Writer Skills - Automations.app plugin handles more than titles and dates, such as who reviews what. Is that so?**

Yes. Review owners are among the elements that the content-editorial-calendar skill includes. The plugin's listing in the Claude marketplace describes the skill as building a "useful, sustainable editorial calendar" and names five components: content roles, audience needs, dependencies, review owners and measurement checkpoints. A calendar built with it therefore records the role of the content, the audience needs behind it, what depends on what, who owns review, and the points at which measurement happens.